**A workspace identifier that begins with `slws_`**

When the question is which workspace a Claude Tag channel setting comes from, the beta Anthropic Terraform provider answers with an identifier prefixed `slws_`. That value is a String and cannot be set in configuration, since it is read-only. The provider names it `slack_workspace_id` and places it in the `slack_workspace` level of `anthropic_beta_claude_tag_slack_channel`, under attributes such as `sources.enabled` and `sources.environment_id`. For the `enabled` setting the full path reads:

```text
sources.enabled.slack_workspace.slack_workspace_id
```